**Authenticating MCP servers that an organization provides to Claude Code users**

A header value placed in Claude Code's managed settings is visible to everyone able to read those settings on the machine, including the user. An administrator providing remote MCP servers therefore picks between a credential meant for that entire audience and per-user OAuth sign-in with no `headers` member. Here `records` sends a shared key, while users sign in to `search` with OAuth:

```json
{"managedMcpServers": {"search": {"type": "http", "url": "https://search.example.com/mcp"}, "records": {"type": "http", "url": "https://records.example.com/mcp", "headers": {"X-Records-Key": "key-issued-for-all-claude-code-users"}}}}
```

This name-keyed object is the `managedMcpServers` setting (v2.1.259 or later). Its entries match HTTP or SSE servers in a project `.mcp.json`, with `headers` and `oauth` optional.